Creating polished visuals faster and with less friction is the purpose that one Claude marketplace listing states for its connector. By the listing's account, users can browse and summarize Canva designs, autofill them, and even generate new ones directly from Claude, so that Canva acts as an AI-powered design agent within their AI workflow. The product described this way is the Canva connector on claude.com.